**Q: Zoom Video SDK, web app. `client.getMediaStream()` gives me undefined. Why?**

Check whether the call comes before the join. In the Zoom Video SDK for Web, `getMediaStream()` works only once `await client.join(...)` has completed, and an earlier call returns undefined. The Zoom plugin's video-sdk/web skill, in Anthropic's knowledge-work-plugins repository, ranks this as the #1 issue that causes video or audio to fail. Moving the call below the awaited join fixes it:

```javascript
// WRONG
const stream = client.getMediaStream();  // undefined!
await client.join(...);

// CORRECT
await client.join(...);
const stream = client.getMediaStream();  // Works
```